**Q: Read vs. write execute tools in Zapier MCP: what's the difference?**

Zapier's MCP server has one tool for each kind of action, as described in the Zapier reference of the build-connector skill in Anthropic's Small Business plugin. `execute_zapier_read_action` runs a search or read action, such as a record lookup or a lead pull. `execute_zapier_write_action` runs a write or create action, and it has real, often irreversible side effects in the connected app. Because of those side effects, the reference puts an approval gate on every write, regardless of what the owner asked for.